A developer shipping features and a product manager automating workflows are the two kinds of user Anthropic named when describing a tool that comes with each seat on its plan for teams. That tool is Claude Code. As Anthropic announced things on January 28, 2026, every Claude Team plan seat includes it, so a teammate does not need a premium seat to have it.